**Q: We have several Claude orgs under one company. For Managed Agents sandbox restrictions, which one counts as "ours," and does trusting the rest make all their keys count as ours?**

The reference point in Claude Managed Agents (beta) is the session's organization, meaning whichever organization runs the session. Its **Organization ID** appears in Organization settings in the Claude Console. Compare that ID with the ID of the organization that owns each key. A mismatch makes the key another organization's key, unless the owner is on your list of trusted organizations for sandboxes.

Trust has an exception. A Claude Code routine token, the kind that code sends to a `/v1/claude_code/routines/` URL, is still treated as another organization's key when it comes from a trusted organization.